**Q: A colleague is leaving and has a pile of GoHighLevel tasks. I heard Task Manager for GoHighLevel can reassign them in bulk and lets me check the changes before anything is altered. True?**

True on both counts. The plugin's `move-tasks` skill changes the date, owner or text of GoHighLevel tasks, either one task or many. Handing over a colleague's tasks is one of the examples in its description, along with moving everything overdue to Monday. The skill shows the old and new values first and makes the change after approval, so you see each change of owner before it is applied.